`/claude-api managed-agents-onboard` starts the onboarding flow for Claude Managed Agents (beta), the Anthropic-hosted surface for server-managed stateful agents. The flow is an interview-driven walkthrough, and its goal is setting up a new Managed Agent. This subcommand comes with the `claude-api` Agent Skill and is entered as follows:

```text
/claude-api managed-agents-onboard
```